A newly promoted growth lead at a software startup sees sign-ups falling short and has a dozen competing ideas from colleagues. He needs an order in which to work. The performance-report skill in Anthropic's Marketing plugin lays out a seven-step optimization process:

1. **Identify** which metrics are underperforming against target or benchmark.
2. **Diagnose** where in the funnel the problem is: impressions, clicks, conversions or retention.
3. **Hypothesize** the cause: audience, message, creative, offer, timing or technical.
4. **Prioritize** the fixes with the biggest impact for the least effort.
5. **Test** by designing an experiment to validate the hypothesis.
6. **Measure** whether the change improved the metric.
7. **Scale or iterate**: roll out wins broadly, and iterate on inconclusive or failed tests.

His colleagues' ideas enter at the third step as hypotheses, and each chosen one is tested and measured before any broad rollout.